Guessing the ID of a recent Claude model from its product name works if two rules are followed. No snapshot date is added, and a minor number is written only when the release has one. Claude Opus 4.7 therefore becomes `claude-opus-4-7`, while Claude Sonnet 5 and Claude Opus 5, both major-version releases, end after the major number as `claude-sonnet-5` and `claude-opus-5`. These rules describe the dateless format, `claude-{name}-{major}[-{minor}]`, which the Claude API has used since the Claude 4.6 generation.